Credentials and MCP servers belong at creation time, on the thread or the runner, whenever Anthropic Ruby SDK code uses a tool runner or may continue a stopped reply by hand. Setting them on individual calls is the pattern to avoid. Whatever params and `extra_headers` the stopped call had, its credentials among them, carry over to the continuing request and no further. Values given per call must be supplied again in four cases: a call failed, a stream broke, you pass a token, or you disable resumption. These rules describe a resume on a message thread, the beta server-side conversation from `client.beta.messages.thread`.